**Reference card: adversarial verifier patterns in math-olympiad**

In step 4 of the math-olympiad skill (a plugin in anthropics/claude-plugins-official), a verifier is a fresh agent with no tools that receives the problem statement and a solution stripped of the solver's reasoning. Its job is to attack the proof, not to grade it. The prompts are loaded from `references/adversarial_prompts.md`. The key patterns are listed here, and the complete list is in `references/verifier_patterns.md`.

| Pattern | What the verifier does |
| --- | --- |
| #4 | It asks whether the theorem specializes to a famous object, such as ζ or quadratic reciprocity, and proves something open about it. If so, there is a gap. |
| #18 | It substitutes the proof's own intermediate identities into any "remaining gap". Recovering the original claim means the argument is tautological. |
| #40 | It takes any "one-line lemma", extracts the general form and seeks a 2×2 counterexample. If the general form is false, it looks for the special structure that saves this instance. |
| #5 | It re-checks the hypotheses of each invoked theorem from scratch. "Continuous on [0,1]" is not "continuous on ℝ". |
| #6 | It examines any infinite sum "bounded" via a regularized value at the boundary. A pole there means the sum diverges. |

The verifier reports in this format:

```
**Verdict**: HOLDS | HOLE FOUND | UNCLEAR

**If HOLE FOUND**:
- Location: [quote the problematic step]
- Pattern: [which check fired, or "other"]
- Why it breaks: [specific]
- Fixable?: [yes with X / no, fundamental]
```

The four detail lines accompany a HOLE FOUND verdict, and the Pattern line accepts "other" when none of the listed checks is the one that fired.